**Keeping a path out of `@` mentions in Claude Code**

Typing `@` and a file in a Claude Code prompt normally places the file's contents directly into the prompt as it is assembled. Since Claude calls no tool in that process, a PreToolUse hook, which runs ahead of tool calls, gets no chance to step in, and matching on `Read` doesn't change that. The mechanism that does stop a given path from being pulled in this way is a `Read` deny rule covering that path.